A webhook endpoint that answers Zoom with a redirect (300-399) or a client error (400-499) will not see that delivery retried, and the same holds for a success code (200-299). Another attempt follows only from a status code ≥ 500 or from a network error, with connection refused and timeout given as examples. These rules are listed as Zoom's "Retry Conditions" in `webhook-server.md`, a rest-api skill example of the Zoom plugin in the anthropics/knowledge-work-plugins repository.